Taking the proxy out or loosening its rules can look like a quick way to get a failing session going, but that is what to avoid. The proxy should stay where it is, its rules should stay applied, and the only network paths to open are those listed in the Agent Proxy documentation. This applies for as long as you are fixing an error during setup of the self-hosted Agent Proxy for Claude Code.